An open-source maintainer has years of notes scattered across loose files and no proper documentation site. He wants a real site on GitBook, kept in version control, without wiring up every piece by hand.

The configure-site skill in the GitBook plugin for Claude, found in the Claude Marketplace, is described as creating and maintaining GitBook documentation sites end-to-end. The listing names these steps. It designs the site's structure from source content, which in his case means those notes. It scaffolds a Git monorepo. It sets up the remote on GitHub or GitLab. And it drives the GitBook API, over either REST or MCP.

Because the skill covers maintenance as well as creation, it applies after launch too, when the maintainer needs to keep the site current.